**Q: Part 1 of the legal-clinic cold-start interview: what else besides practice area?**

Two groups of questions, one about the clinic and one about its clients. On the clinic side, the cold-start interview in Anthropic's legal-clinic plugin asks for the clinic's name and school, how many students it has this semester, roughly how many cases are active at a time, and how many supervising professors or attorneys there are.

On the client side, it asks about typical client situations, meaning who walks in and what they are facing. It also asks which languages are spoken beyond English and what the common referral sources are, such as legal aid, a court self-help center or community organizations.